A developer is copying a trail-maintenance work-order assistant into AWS GovCloud (US). Her checklist from the earlier Amazon Bedrock deployment says to turn on 30-day data retention and then call Claude Opus 5.6, and she wonders whether the steps carry over.

GovCloud (US) has different terms. There, Claude Opus 5.6 is offered only with zero data retention, so a retaining mode is not the route to the model. Access is limited to customers who are eligible for Enterprise Frontier Safeguards.

Eligibility is what counts: the customer doesn't set up Enterprise Frontier Safeguards in order to get this access. Her revised checklist starts with a question for the AWS account team, namely whether this account can use Claude Opus 5.6 in GovCloud (US).